**Q: When I send a JSON schema to the Claude API with structured outputs, what gets kept, and for how long?**

Only the JSON schema is cached, for up to 24 hours since it was last used. Your prompts and Claude's outputs are not stored. On that basis, structured outputs has qualified eligibility for zero data retention (ZDR), and restrictions apply to Covered Models.

In a feedback classification request, for instance, the feedback text in your prompt and the classification Claude returns are not stored. The schema describing fields like category, tags and sentiment is the piece that gets cached. The 24-hour window is measured from the schema's most recent use, not from the first time you sent it.